**Q: If I mistype the Bedrock project in my Anthropic provider block, will Terraform catch it? And what happens when I leave it blank?**

The provider doesn't verify it. With `platform = "bedrock"` (Claude Managed Agents on Amazon Bedrock), the Anthropic Terraform provider reads the Amazon Bedrock project from `workspace_id` and doesn't check that the project exists. A missing project shows up when a run reads or deletes a resource: the run stops with `Cannot tell whether the resource exists`.

The value is either `default` or an ID beginning with `proj_`, such as `proj_01AbCdEf23GhIj`. Leave the argument out and it becomes `default`.

The provider also creates neither Amazon Bedrock projects nor IAM roles, so set up whichever of those you need outside this provider.